Two controls work together when Go tools on the Claude API are gated by approval. One is the check in each handler, which decides whether a single call does its work. The other caps the automatic tool use loop that the beta tool runner (`BetaToolRunner`, `toolrunner` package) drives. A developer who adds the first should leave the second in place, and that second control is `MaxIterations`.